**Are the published Claude moderation costs what I'll really pay, and can I trim them?**

*I saw $3,610 a month for 1 billion posts on Claude Haiku 5.5 and want to put it in a budget.*

Treat it as an estimate, because your actual costs might differ. Anthropic's moderation figures are based on a batch processing prompt and on fixed assumptions, such as 100 characters per post, 3% of messages flagged and 50 output tokens per flagged message.

To cut output tokens further, remove the `explanation` field from the JSON response that you ask Claude to return. That field holds Claude's reason for flagging a message. It is also what lets you tell users why their content was flagged, so consider whether you need that feedback before dropping it.